Five Zoom Rooms playlist operations share one OAuth scope in the granular scopes reference of the Zoom plugin in anthropics/knowledge-work-plugins. Adding a Digital Signage library playlist, editing it, removing it, updating its content items and updating the rooms it is published to are all mapped to `zoom_rooms:write:digital_signage_library_playlists:admin`, with `zoom_rooms:write:digital_signage_library_playlists:master` given as the other variant.